**Q: Labels on Workspaces? I want to mark team and environment.**

Use `tags`, an optional parameter of the Claude API's Create Workspace endpoint (`POST /v1/organizations/workspaces`). It holds user-defined tags as key-value pairs in which the values are strings. The restriction to remember is that a key may not begin with `anthropic`, so `anthropic-team` is off limits while `team` is fine.

```json
{
  "name": "Search Team",
  "tags": {
    "team": "search",
    "environment": "staging"
  }
}
```

The returned Workspace object carries a `tags` field with the same map shape.